**Q: I already know the fix I want in my Claude app's prompt. Must the hill-climbing loop still do a whole transcript analysis first?**

No. The analyze step of an eval hill-climbing round can skip the analyzer when the next change is already clear, either because a specific fix was named or because the last round's result points straight at one. Write the round's `vN/change.md` file, which records the change's rationale, directly. When the next move isn't clear, spawn one fresh analyzer subagent with the Claude Code Task tool. It reads the training transcripts and proposes the change for that round.